**Worked example: a `pdf-editor` skill from packaging to revision**

This example follows the last two steps of the skill-creator guide, a document in the skill-development skill of the plugin-dev plugin (repository anthropics/claude-plugins-official). A skill is a folder with a SKILL.md instruction file and optional bundled resources. The guide uses `pdf-editor` as an example skill, built for requests like "Help me rotate this PDF" and storing a `scripts/rotate_pdf.py` script.

Suppose an author has finished the skill and wants the package placed in `./dist`. The script `package_skill.py` takes the skill folder as its first argument and accepts an output directory as an optional second one, so the command has this form:

```bash
scripts/package_skill.py <path/to/skill-folder> ./dist
```

Suppose the automatic validation fails on this first run. The script lists the errors and exits, and no package is created. Following the guide, the author corrects the problems and repeats the command.

After the skill has been tested, the user may ask for improvements. The guide calls this Step 6, "Iterate", and notes that such requests often come immediately after use, while the user has fresh context of how the skill performed. Its four-part workflow applies to `pdf-editor` as follows:

1. Use the skill on real tasks, here by rotating actual PDF files.
2. Notice struggles or inefficiencies during that work.
3. Identify how SKILL.md or the bundled resources, such as `scripts/rotate_pdf.py`, should be updated.
4. Implement the changes and test again.